`merchant_tools.py` is the tool layer of `merchant_agent_sdk`, the Claude Agent SDK runtime for the merchant agent in anthropics/commerce-agents. It is an in-process MCP server built over `MerchantToolExecutor`, and it receives the `mcp__merchant__*` calls made by the Claude Code CLI that the SDK starts. Beside it, `agent.py` provides `make_options()`, which builds the options, and `run_turn()`, which sends a turn and collects it. Behind the tools sits a `MerchantBackend`: `MockRetailMerchant` unless another is supplied, and the deployer's own backend in production.